Fewer stretching routines reached the fitness app's database than its developer had requested from Claude, and nothing in the output explained the gap. His Rust code handled the successful answers from the bulk job and skipped every other line in silence.

In the Message Batches API on Claude Platform, a request can end as succeeded, errored, canceled or expired. Using the Anthropic Rust SDK, he matches `line.result`, the outcome on each result line, against two named `MessageBatchResult` variants and lets a final arm report the rest through `other.kind()`:

```rust
let id = line.custom_id;
match line.result {
    MessageBatchResult::Succeeded(result) => {
        println!("[{id}] {:?}", result.message.stop_reason);
    }
    MessageBatchResult::Errored(result) => {
        eprintln!("[{id}] {:?}", anthropic::ErrorEvent::from(&result.error).kind());
    }
    other => eprintln!("[{id}] {}", other.kind()), // canceled or expired
}
```

Every result line now leaves a trace. A succeeded message may still be refused or cut off, so he checks `stop_reason` before saving it.